**`allowed_hosts` as the outer bound for `allowed_domains`**

`allowed_hosts` belongs to a cloud environment with `limited` networking in Claude Managed Agents (beta header `managed-agents-2026-04-01`), and it also applies to `web_search` and `web_fetch`. Session create and session update compare the web tools' `allowed_domains` against it. Creating a session fails with a 400 error if an enabled web tool has an entry outside `allowed_hosts`, and so does an update that adds one. Matching differs between the lists: `docs.example.com` is within `["docs.example.com"]` or `["*.example.com"]`, but not within `["example.com"]`.